**How the Claude judge grades a RAG pipeline end to end**

Retrieval augmented generation (RAG) lets Claude answer from a knowledge base by retrieving relevant passages first. The Claude Cookbook guide "Retrieval augmented generation" (published July 2, 2024) measures the final output of such a pipeline with an end-to-end evaluation over 100 questions. For each question, the pipeline produces a Generated Answer, and a second Claude model acts as judge and compares it with a reference called the Correct Answer. In the recorded run, Claude 3 Haiku generated the answers and Claude 3.5 Sonnet judged them.

Every verdict has the same shape. The reasoning comes first, the `true` or `false` decision follows, and `<content>` tags wrap both:

```
<content>
<explanation>The Generated Answer is incorrect because it omits a key region ...</explanation>
<is_correct>false</is_correct>
</content>
```

Claude 3.5 Sonnet graded on substance. Answers that reworded the reference, restructured it as bullet points, or elaborated on it were repeatedly marked `true`, provided that the critical information of the reference was present and nothing contradicted it.

Missing content was treated differently. The verdict above came from a question on regional availability. The Generated Answer named Canada and Europe, both correct, but left out the United States. That single gap made the answer `false`.

Accuracy is printed while the evaluation is still running. After 60 questions, about 6.5 minutes in at roughly 6 to 7 seconds per question, the recorded run stood at 0.8167. That value belongs to the Claude 3 Haiku and Claude 3.5 Sonnet pairing, and absolute numbers differ when the evaluation is run on current models.